**I moved my auth server's token and registration endpoints onto my Claude Platform MCP tunnel. I figure the MCP server itself can stay untouched?**

It needs a change as well. When OAuth is routed through an MCP tunnel (research preview on Claude Platform), the MCP server's `/.well-known/oauth-protected-resource` response should name the tunnel hostname as its authorization server:

```json
{
  "resource": "https://mcp.<tunnel-domain>",
  "authorization_servers": ["https://auth.<tunnel-domain>"]
}
```

This example goes with proxy routes named `mcp` for the MCP server and `auth` for the authorization server. The value in `authorization_servers` is the same URL that the authorization server publishes as its `issuer`. Your public allowlisted hostname doesn't appear in this response.